Migrating to Claude Opus 5.5 was the stated way to keep fast mode for applications built on an older Opus model. The reason was a removal scheduled for November 30, 2026: once it took place, setting `speed: "fast"` in a request to `claude-opus-4-8` would produce an error. The change came from the October 30, 2026 deprecation of fast mode for Claude Opus 4.8.